**`spend_limits.increase_requests.list` and `.retrieve` (Anthropic Python SDK, beta)**

`client.beta.organization.spend_limits.increase_requests` reads spend limit increase requests in the Anthropic Python SDK with two beta methods. `list(**params)` returns `SyncPageCursor[BetaSpendLimitIncreaseRequest]` from GET /v1/organizations/spend_limit_increase_requests. `retrieve(spend_limit_increase_request_id)` returns one `BetaSpendLimitIncreaseRequest` from GET /v1/organizations/spend_limit_increase_requests/{spend_limit_increase_request_id}. Although the Python attribute is nested under `spend_limits`, the HTTP path is not nested under /spend_limits.

```python
client.beta.organization.spend_limits.increase_requests.list(**params)
client.beta.organization.spend_limits.increase_requests.retrieve(spend_limit_increase_request_id)
```